**What `subject_claim: oid` corrects**

`subject_claim: oid` belongs in the issuer entry of a self-hosted Claude Managed Agents server whose OIDC identity provider is Microsoft Entra ID:

```yaml
subject_claim: oid
```

Entra ID hands the same person a different `sub` value in each client application. Under the default setting, the server would therefore record that one person as several creators. With this line in the entry under `auth.issuers`, that split is avoided.